A board-game studio is sketching a rulebook drafter in Python, and one engineer proposes a hand-written `while True` loop so that designers see every token, including the text Claude sends to tools.

On the Claude API, that manual loop is meant only for applications that don't use the Python SDK's tool runner and need per-token streaming with tools. The runner, `client.beta.messages.tool_runner(...)`, executes tools for the app and can itself stream with `stream=True`.

If the studio stays off the runner, each user-defined tool passed to `client.messages.stream(...)` should carry `eager_input_streaming: True`, which streams its input as it is generated:

```python
tools = [{
    "name": "save_chapter",
    "description": "Save a rulebook chapter",
    "eager_input_streaming": True,
    "input_schema": {
        "type": "object",
        "properties": {"text": {"type": "string"}},
        "required": ["text"],
    },
}]
```

The server then no longer validates the input, so the studio's code must validate the parsed object before `save_chapter` runs.